**Q: What ID formats do the project analytics filters accept? And does filtering by group use who's in the group right now?**

For `filter[]` on Get Project Usage (`GET /v1/organizations/analytics/projects`, Claude API beta, Claude Enterprise plan, `read:analytics` key), the value forms are:

- `project_id` takes a tagged project id (`chan_...`).
- `user_id` takes a tagged user id (`user_...`), as emitted in responses.
- `rbac_group_id` takes the tagged id (`rbac_group_...`, as emitted in responses and by the spend-limits API) or a bare group UUID.

Group filtering doesn't go by current membership. It uses time-of-usage attribution, which matches users who held the group at any point during each covered UTC day. Someone who has since left the group still matches for the days when they held it.